Pharmacy students keep reporting blank flashcards, yet the on-call pager for the card generator, which watches the share of failed Claude API calls, has been silent all month. The blanks are refusals. A safety classifier, a check that runs on requests and responses, declined the request, and the response came back with HTTP 200 and `stop_reason` set to `refusal`. Error rates don't include these responses.

The fix is two counters that sit apart from the error metric. Log one event for every refusal. Log a second event for every response that a fallback model served, meaning another model answered the same request after the first declined. Then set the alert on the difference between the two totals. If a day shows 90 refusals and only 60 fallback answers, that gap of 30 is what should page someone.